`idleCompaction` is the Claude Code setting that governs compaction of conversations you leave idle. Idle compaction can run below the auto-compact window you set, so a conversation can be compacted before it reaches a size you chose with a command like `/autocompact 1M`. Turn idle compaction off if you want to prevent that.